The subscription list in MCP Events, the Beta extension `io.modelcontextprotocol/events`, belongs to the client. A subscription is a request to receive one event type with particular arguments, and the client is the party that keeps track of which ones it has made. No server method lists a client's subscriptions. The `events/list` method returns the event types a server offers, which is different information. The client is able to rebuild server-side state at any time.